# Design note: when an egress allowlist change takes effect

**Scope:** `allowedEgressHosts`, the egress allowlist of Claude Desktop on third-party (3P), which the app checks before Web Fetch retrieves a URL in the Claude tab.

**Making the edit.** Public web pages and package sites have shortcuts in version 20.3155.0 or later. The buttons **Public web pages (web fetch)** and **Package managers** sit under **Capabilities** > **Allowed egress hosts** in the in-app configuration window, and on the **Capabilities** page of the Enterprise Admin Console, though not in a permission policy. They add object entries. When only objects are left in a list that already held a host or was set to empty, both places also add `none.invalid`, an entry matching no website.

**Normal timing.** From 20.3155.0, a running app picks up the changed list after its next configuration check, with no restart. Open chats, tasks, and Code sessions switch to it at the next message.

**Cases that wait.**

- Code sessions over SSH, in WSL, or with background work keep the old list until they start again. For that reason the app still asks the user to restart when a host is removed.
- With a configuration from the Enterprise Admin Console or a bootstrap server, a second changed setting that needs a restart holds the new list back too. A removed host stays open until that restart.
- Before 20.3155.0, any list change from the console or a bootstrap server waits for the restart.

**Dependency outside the app.** An added host also has to pass the perimeter firewall, a separate outer layer. If the corporate network blocks the host, it stays unreachable after the new list applies.